So that a law student does not face "what do you want to study today" at the start of each session, Anthropic's claude-for-legal Law Student plugin gives its bar-prep, flashcards, drill and irac skills one common schedule to follow. That schedule is not fixed at creation, since it is revised as sessions get completed. It is produced by the `study-plan` skill, whose own phrase for the result is "a living plan, not a calendar export".